A developer who wants to build notifications that go out across several channels with Novu can find skills for that work in the Claude marketplace. The plugin that holds them is simply called Novu, and its listing sits at claude.com/marketplace/plugins/novu. Its stated purpose is to provide skills for multi-channel notification building with Novu.